**Why end-of-session counts go missing when each runner serves one session**

Prometheus scraping at a 15 to 60 second interval seldom sees how sessions ended if the runner process is gone moments later. That happens in a Claude Code self-hosted environment (public beta, Team and Enterprise plans) when runners use `--capacity 1` and keep the default `--drain-grace-sec 0`, a setup called a one-shot environment. The session ends, a counter ticks up, the process exits, and its series disappears before the next scrape in most cases. The affected series are the terminal counters: `sessions_completed_total`, `sessions_failed_total` and `sessions_interrupted_total`.